**Patching new TLS files into a Kubernetes MCP tunnel install**

With a new `tls.crt` and `tls.key` that have passed their check, a Helm install of a Claude Enterprise MCP tunnel gets them through a dry-run `create` piped into a `patch`. Work in the folder where the two files sit.

```bash
kubectl -n mcp-tunnel create secret generic tunnel-tls \
  --from-file=tls.crt --from-file=tls.key --dry-run=client -o yaml |
  kubectl -n mcp-tunnel patch secret tunnel-tls --patch-file /dev/stdin
```

The target is the `tunnel-tls` Secret, the one that `serverCertSecret` names.